**Prompt cache lifetime**

The prompt cache, where Claude stores its processed work for reuse in follow-up requests, lives for 5 minutes according to Claude Academy's course on Claude with Google Cloud's Vertex AI. Because of that short life, prompt caching helps only when an application sends the same content repeatedly. That situation arises extremely often in real applications. System prompts and tool definitions are typical examples, since they rarely change from one request to the next.